**Worked example: reading a mobile-first grid generated by Claude.ai**

Anthropic's article "Build responsive web layouts" (October 10, 2025) showed code that Claude.ai returned for a product landing page with a fixed header, hero section, three feature cards and footer. An excerpt:

```html
<meta name="viewport" content="width=device-width, initial-scale=1.0">
<style>
  .header {
    position: fixed;
    top: 0;
    width: 100%;
    z-index: 100;
  }

  .feature-grid {
    display: grid;
    grid-template-columns: 1fr;
  }

  /* Tablet and up: 2 columns */
  @media (min-width: 768px) {
    .feature-grid {
      grid-template-columns: repeat(2, 1fr);
    }
  }

  /* Desktop: 3 columns */
  @media (min-width: 1024px) {
    .feature-grid {
      grid-template-columns: repeat(3, 1fr);
    }
  }
</style>
```

The base rule gives the cards one column. Each media query is a breakpoint, a viewport width at which styles change: the grid becomes two columns from 768px and three from 1024px. The header stays pinned to the top of the page across its full width.

Those two widths are the standard breakpoints, and the same article cautioned that they don't suit every layout. Many layouts use 768px and 1024px but need adjustments at other widths, where their particular content wraps or overflows. Its advice for improving an existing layout was to audit breakpoints against content needs instead of generic device widths. In a project with several stylesheets, asking Claude Code to "find rigid layouts and suggest flexible alternatives" has it examine grid configurations, fixed-width containers and inflexible flexbox patterns.

A card grid can also do without breakpoints. For most card grids, the article said, this Grid declaration gives the most flexible responsive behavior with no media queries:

```css
grid-template-columns: repeat(auto-fit, minmax(300px, 1fr))
```